**Q: As a Claude Tag admin, short of switching it off in Slack, what do the enforced controls actually stop?**

Three enforced controls restrict Claude Tag without turning it off, and each stops something different:

- **The spend limit** stops new work in a channel once either limit is reached.
- **`Who can tag Claude`** decides who can use Claude Tag at all.
- **A blocked connector**, one your organization blocks under Organization settings › Connectors, is stopped when a member's own connectors serve their request in a channel.

These differ from `How Claude participates` and the muting commands, which are only guidance that Claude Tag follows. Pick the control by what you need to limit: spending, people, or a particular connector.